**Which tests guard cache stability in anthropics/commerce-agents, and do I need my own?**

Three files do, according to the commerce-prompt-caching skill in Anthropic's commerce-builder plugin. `tests/test_role_registries.py` builds each role's prompt and tools twice and compares the bytes, checks the cache marks, and checks that non-prompt settings change nothing. `commerce-common/tests/test_prompt_assembly.py` covers the block builders, the context clock, the rolling marker (the breakpoint on the newest persisted message) and the cases where that marker is skipped. `tests/test_turn_loop.py` pins both the shopping and merchant loops to the same blocks, marker and clean history.

As for your own suite, the skill says a deployment's tests carry the same three checks.